If a stipulation is mistaken for a discovery dispute, or an administrative motion for a dispositive motion, the deadline rule attached to it can be wrong. Such errors are possible because the labels an agent puts on court filings are heuristic, so a reviewer should open and read the filing itself instead of relying on its label. That is one of the pre-deployment warnings in the README for `docket-watcher`, a Claude Managed Agent template in Anthropic's anthropics/claude-for-legal repository.